**Fields of `span.outcome_evaluation_end`**

`span.outcome_evaluation_end` is emitted by Claude Managed Agents on Amazon Bedrock (beta) when an outcome evaluation cycle completes. Besides the verdict in `result`, it carries `explanation`, a human-readable account of the verdict that for `needs_revision` describes which criteria failed and why. `iteration` is the 0-indexed revision cycle. `outcome_id` is the `outc_` ID of the outcome being evaluated, and `outcome_evaluation_start_id` is the id of the corresponding `span.outcome_evaluation_start` event. `usage` sums token usage across all grader model requests within the cycle.